**I just became the admin for our Claude Enterprise account. What can I do to keep token usage under control?**

You have five main levers on Claude Enterprise. First, set spend caps. Second, configure role-based access controls, which let you manage access and budgets for groups of users as a unit. Third, educate users, since many don't know how many tokens their sessions use. Fourth, match the model and effort level to each task. Fifth, measure what the spend produces.

Spend limits are the primary tool among these. Admins who set limits proactively and educate their users can cut waste and make sure high-value use cases get the capacity they need from the organization's shared consumption pool.